**Q: Compliance Settings, `state` field: what does it actually tell me?**

It tells you whether the Compliance API is enabled for your organization. In the Compliance Settings object of the Claude API, a `state` of `{"type": "enabled"}` means the Compliance API is on, and `{"type": "disabled"}` means it is off.

You set the field through the beta endpoint `POST /v1/organizations/compliance_settings`, and the response reports it back in object form. Don't read `disabled` as a sign that nothing is being captured. Disabling stops the capture of organization activity events in general, but Access Transparency events are still captured, and the Compliance API activity feed returns them after the API is enabled again.